**Q: What gets written to the config after Part 0 of the commercial-legal cold-start interview?**

Part 0 covers who uses the plugin and what is connected. After it, the cold-start-interview skill of the Commercial Counsel plugin (anthropics/claude-for-legal) has Claude write two sections, `## Who's using this` and `## Available integrations`, immediately after the `## Who we are` section in the plugin config. Claude also updates `## Outputs` so that the work-product header depends on the user's role: a lawyer gets "PRIVILEGED & CONFIDENTIAL — ATTORNEY WORK PRODUCT", and a non-lawyer gets "RESEARCH NOTES — NOT LEGAL ADVICE". The config file is:

```
~/.claude/plugins/config/claude-for-legal/commercial-legal/CLAUDE.md
```